Two families of mistakes stop a Claude Managed Agents (beta) preview stream from opening, and each has its own error. Requesting previews of anything besides `agent.message` or `agent.thinking` brings back a 400 that names `event_deltas`. Using a path that doesn't exist (such as `/threads/{thread_id}/events/stream` in place of `/threads/{thread_id}/stream`), supplying a wrong ID, or omitting the managed-agents beta header entirely brings back a 404 on the stream URL.